**My scripts run on a remote VM, but someone has to click through OAuth in a browser. What's the sequence with the MCP Inspector?**

Start with a web Inspector running on the VM with a known `MCP_INSPECTOR_API_TOKEN`, and export the same value in your shell. If you skip the export, the handoff's `deepLink` has no `autoConnect` token and the web client rejects it. Then run two commands:

```bash
# Print what the human needs for the browser login
mcp-inspector --cli --server-url https://api.example/mcp --print-handoff

# Block until the token lands, then make the call
mcp-inspector --cli --transport http --server-url https://api.example/mcp \
  --wait-for-auth 120 --method tools/list
```

The first command prints the handoff JSON and exits. The second waits for the stored token and calls `tools/list` with it, or exits with code `3` (`auth_wait_timeout`) after 120 seconds.